`event.stop_reason.type` on `session.status_idle` decides whether a Python loop following Claude Managed Agents (beta) workflow runs (executions of agent-written multi-agent programs) continues. It keeps reading on `requires_action`, and on `end_turn` while a run is open. It stops on `end_turn` with none open, or on `session.status_terminated`. Reasons such as `budget_reached`, `retries_exhausted`, or `refusal` need your own handling; this loop only prints them and exits. `open_runs` holds unended runs, and `stream` is the session's event stream.

```python
for event in stream:
    match event.type:
        case "session.status_idle":
            match event.stop_reason.type:
                case "end_turn":
                    if not open_runs:
                        break
                case "requires_action":
                    pass
                case _:
                    print(f"Session idle: {event.stop_reason.type}")
                    break
        case "session.status_terminated":
            break
```